**`max_characters` on the `text_editor_20250728` tool**

`max_characters` is an optional numeric field on the `text_editor_20250728` tool definition in the Claude API beta Messages endpoint (`POST /v1/messages`). It sets the maximum number of characters displayed when the tool views a file, and its minimum value is 1. The tool's name in this version is `str_replace_based_edit_tool`. Leaving the field out means the full file is displayed.

```json
{
  "type": "text_editor_20250728",
  "name": "str_replace_based_edit_tool",
  "max_characters": 10000
}
```